The maintainer of a multiplayer game server has tuned two helper agents, a reviewer and a test writer, and wants the lead agent to hand work to those helpers or to a copy of itself and to nobody else. Claude Managed Agents (beta) expresses this in the coordinator's `multiagent_20261001` config. `predefined_agents` names the roster, and disabling `inline_agents` limits delegation to that roster. The setting appears twice, once under `subagents` (delegated threads) and once under `workflows` (runs for many-piece work), so disable it in both. Pass this value to `client.beta.agents.create` in the Python SDK, where `reviewer` and `test_writer` are previously created agents:

```python
multiagent={"type": "multiagent_20261001",
            "subagents": {"type": "enabled", "predefined_agents": [reviewer.id, test_writer.id, {"type": "self"}],
                          "inline_agents": {"type": "disabled"}},
            "workflows": {"type": "enabled", "predefined_agents": [reviewer.id],
                          "inline_agents": {"type": "disabled"}}}
```

The lead then works only with the listed agents, with no inline ones.